Java developers opting in to server-side refusal fallbacks (beta) can either accept the defaults or pick the fallback models themselves. Both choices are made on the Claude Java SDK's beta `MessageCreateParams.builder()`, along with the beta flag `AnthropicBeta.SERVER_SIDE_FALLBACK_2026_07_01`. Picking a model means building a `BetaFallbackParam` and passing it to `.fallbacksOfFallbackParams(...)`, whereas accepting the defaults is a call to `.fallbacksDefault()`.

```java
// com.anthropic.models.beta.messages.MessageCreateParams
MessageCreateParams.builder()
    .model("claude-fable-5-2")
    .maxTokens(16000L)
    .addBeta(AnthropicBeta.SERVER_SIDE_FALLBACK_2026_07_01)
    .fallbacksOfFallbackParams(List.of(
        BetaFallbackParam.builder().model(Model.CLAUDE_OPUS_4_8).build()))
    .addUserMessage("Hello")
    .build();
```